**Starting and showing your own video after joining a Zoom Video SDK session**

To start the local user's video and display it in a Windows application built on the Zoom Video SDK, two steps run once the session is joined. Video is started through the video helper, and the application then subscribes to the user object that represents itself.

```cpp
sdk->getVideoHelper()->startVideo();
IZoomVideoSDKUser* myself = sdk->getSessionInfo()->getMyself();
SubscribeToUser(myself);
```

Here `SubscribeToUser` is an application-defined helper that subscribes to the given user's video canvas. The Zoom plugin's `video-sdk/windows` skill, in anthropics/knowledge-work-plugins, places both steps in the `onSessionJoin()` callback of its event-driven pattern.